GCC High and DoD tenants authenticate at `login.microsoftonline.us`, which keeps them from using the OS identity broker for most Claude Desktop on 3P features. Foundry, gateway, Amazon Bedrock, Workforce Identity, and managed MCP server sign-ins send the broker to `login.microsoftonline.com`, so brokered sign-in for them supports commercial tenants and Microsoft 365 GCC tenants only. One component has no such limit: the local Microsoft 365 connector picks its sign-in host from its `azureCloud` setting.